Turning one async call into an ordinary call is the Claude Messages API fix to choose when Claude might need the `tool_reference` blocks in that call's progress update or late result. Simply deleting the blocks clears the error, but Claude doesn't receive what was deleted. After the conversion, the call has one final result that holds only those blocks. The change is limited to that call: the others can remain async, and the wait tool keeps its place in `tools`.